**My Zoom Video SDK join on iOS fails instantly. That's probably a camera or microphone permission problem, isn't it?**

Probably not, going by the fast decision tree in the Video SDK iOS preflight runbook of the partner-built Zoom plugin in Anthropic's knowledge-work-plugins repository. It links a join that fails immediately to an invalid or expired token or a session field mismatch. Permission or device problems belong to a different symptom, stuck media state, which the tree also attributes to a listener binding or order issue. A third branch covers inconsistent behavior after an update, which points to a version mismatch between the wrapper and the native SDK.